Teams that share one Claude for M365 deployment sometimes need different AWS roles, regions, or gateway URLs. For gateway, Bedrock direct, and Vertex AI direct connections, such values can live on each user as Microsoft Graph extension attributes, which suit non-secret data only. They reach the add-in as ID token claims during sign-in, and the manifest has to set `entra_sso=1` for that to happen. After the initial setup is complete, the `claude-for-msft-365-install` plugin writes them with this command:

```text
/claude-for-msft-365-install:update-user-attrs
```